A systems administrator at a manufacturing plant looks after scheduling software whose maker stopped sending fixes years ago. It still runs, so the plant manager asks why it should be counted as a danger at all.

Anthropic's Code Modernization Playbook gives the reasoning. It says security vulnerabilities multiply as legacy systems stop receiving patches or updates from vendors who have long since moved on to newer technologies. Each unpatched vulnerability represents a potential entry point for malicious actors. The guide adds a second weakness: legacy systems often lack the monitoring and security controls that modern architectures provide by default. The administrator can therefore make two points drawn from the playbook, one about flaws that go unpatched once the vendor has moved on, and one about safeguards that older systems often do not have.